**I've used PHP editors for years and I'm used to jumping to where a function is declared and seeing errors as I go. Which of those features does the PHP LSP plugin bring to Claude Code?**

Both of the ones you mention are included. For `.php` files, the PHP LSP plugin supplies go to definition, which covers jumping to a declaration, and real-time diagnostics, which covers flagging problems. Its Claude marketplace listing names four more features alongside those two: code completion, signature help, find all references and symbol search. All six come through the plugin's integration of Intelephense, a PHP language server, into Claude Code. Intelephense must be installed globally first, using `npm install -g intelephense`.